A typo sits in a note attached to a security sign-off in claude.ai, and the engineer who wrote it has moved to another project at the parcel-locker company. The team's workaround is a shared spreadsheet of corrections, kept because they believe only the author can edit the note.

The spreadsheet isn't needed. On the Security posture page, a member with **Can manage** can replace and delete comments, including comments that other members saved. **Can manage** is a setting in the **Security posture** row of a custom role's **Admin permissions** tab, and it takes effect for members whose role type on the Members page is **Custom**. **Can view** lets a member only see the page.

Take care not to fix the typo by clearing the attestation: clearing deletes its comment, and that deletion cannot be undone.